A security engineer turned off Claude Code's web-fetching tool and assumed outbound traffic was closed. A colleague points out that a script run from the shell could still call out. She asks what actually stops that.

According to Anthropic's AI-native SDLC playbook (August 21, 2026), the `sandbox` setting closes a gap that permissions cannot. A tool-level deny on `WebFetch` doesn't stop a shell command reaching the network; the OS-level domain allowlist in `network.allowedDomains` blocks egress outright. An excerpt from its example managed settings:

```json
"sandbox": {
  "enabled": true,
  "failIfUnavailable": true,
  "allowUnsandboxedCommands": false,
  "network": { "allowedDomains": ["git.internal.example.com", "registry.npmjs.org"] }
}
```

Two keys make the sandbox a gate. With `failIfUnavailable` true, Claude Code refuses to start when the sandbox cannot initialize. With `allowUnsandboxedCommands` false, a command that fails inside the sandbox cannot be retried outside it.